**Q: How do I get Claude Code to show me what it intends to do before it edits anything?**

Use **plan** mode, the Claude Code permission mode in which Claude proposes its changes and you approve them before anything changes. The steps are short:

1. Press **Shift+Tab** until you see "plan". That keystroke cycles through the permission modes, which control how much Claude may do without asking.
2. Describe the change you want.
3. Read the proposal and decide whether to approve it.

You get the full proposal before a single file is touched. That differs from **default** mode, where Claude asks before risky edits or commands, and from **acceptEdits**, where file edits go through without asking.